Five rows sit in the upgrade spreadsheet of an agency that builds booking tools for hotels, one for each new Claude model a client might adopt. The engineer filling in the "instructions" column finds only four documents and suspects that one is missing.

Nothing is missing. The Claude Platform documentation covers five models with four migration guides, because two of the models share a guide:

- Claude Fable 5.2 and Claude Mythos 5.2: one combined guide
- Claude Opus 5.6: its own guide
- Claude Sonnet 5.6: its own guide
- Claude Haiku 5.5: its own guide

A migration guide explains how to move to one of the latest Claude models from a previous Claude version. In the spreadsheet, the engineer enters the "Claude Fable 5.2 and Claude Mythos 5.2 migration guide" on two rows and gives each of the other three rows a guide of its own.